**`metadata` updates: add, change, keep, delete**

`metadata` on a Claude Managed Agents (beta) agent is a set of keys and values that an update merges per key. A supplied key is added if it is new and updated if it already exists. A key that the request leaves out stays in place. A key whose value is set to `null` is deleted. In Python, this call removes `team` and leaves every other key alone:

```python
client.beta.agents.update(
    agent.id,
    metadata={"team": None},
)
```